**Decision guide: should your organization enroll in the Development Partner Program?**

The Development Partner Program lets an eligible organization permit Anthropic to use its Claude Code sessions to improve services and train models. Work through these questions before deciding.

**What happens if we stay out?** The default continues. Anthropic does not train its models on data you generate with commercial products such as the Claude API or Claude for Work. Enrolling is a voluntary opt-in.

**Are we comfortable with what is shared?** Sharing is limited to Claude Code input and output tokens that come from the first-party Claude API. With commercial products, it leaves out the Claude apps and any API calls unrelated to Claude Code. Base the decision on your Claude Code activity.

**Can we accept a setting that covers the whole organization?** Enrollment applies to every member, so one team's wish to contribute brings in everyone else too. All members are informed once the organization has enrolled.

**Is the storage period acceptable?** Anthropic keeps the shared data securely for up to two years. Data used for model training is not associated with other customer information.

**How reversible is the choice?** You may exit whenever you like. Leaving does not cancel retention, however: data provided earlier is still stored for up to two years.

Enrollment suits an organization that wants to contribute, can commit all of its members, and accepts the retention period. An organization that expects past data to be removed on exit should stay with the default.